**Keeping Claude working during a slow hook**

A deployment, a full test suite, or a call to an external API can take a long time, and on most events Claude Code makes Claude wait until a hook has finished. To avoid that wait, move the hook to the background so Claude proceeds while it runs. Only `type: "command"` hooks offer this option; other handler types don't have the field. The switch is `async`, added to the hook's configuration:

```json
"async": true
```